**Closing out a Zoom meeting's record**

Finalizing a tracked meeting involves marking it `ended`, saving the `end_time` and the `duration` in minutes from the webhook's `payload.object`, and calling `processMeetingRecords` for post-meeting processing. One condition applies: a stored record for the meeting must already exist, which the code tests with `if (state)`. The same test guards the handlers for `meeting.participant_joined` and `meeting.participant_left`, so events for an untracked meeting change nothing. The function that does this on `meeting.ended` is `handleMeetingEnded`, in the "Meeting Details with Event Subscription" use case of the partner-built Zoom plugin in anthropics/knowledge-work-plugins.